Felipe works on a game studio's tools team, where agents run on Google Cloud (Anthropic managed). He copied a colleague's command for fetching a session's history, but it expects an Anthropic API key in an environment variable, and what he has is the `gcloud` command-line tool.

On Google Cloud (Anthropic managed), the request to List Events, the Claude Managed Agents beta endpoint that returns a session's events, uses a Google application-default access token as the bearer token. The shell produces the token inline:

```bash
curl https://claude.googleapis.com/v1/projects/$ANTHROPIC_GOOGLE_CLOUD_PROJECT/locations/global/workspaces/$ANTHROPIC_GOOGLE_CLOUD_WORKSPACE_ID/invoke/v1/sessions/$SESSION_ID/events \
    -H 'anthropic-version: 2026-10-21' \
    -H 'anthropic-beta: managed-agents-2026-04-01' \
    -H "Authorization: Bearer $(gcloud auth application-default print-access-token)"
```

The command `gcloud auth application-default print-access-token` prints the token, and its output fills the `Authorization` header after the word `Bearer`. The project and workspace ID are part of the URL.